A gift-idea chatbot lets Claude look online during the first few turns, then withdraws that ability once a shortlist exists. The developer figured that taking something away is harmless to caching, yet the turn right after the withdrawal misses the cache.

Removal counts as a change. On the Claude API, disabling the web search tool invalidates the system and messages prompt caches, exactly as enabling it does. The cache follows the order `tools` → `system` → `messages`, and toggling web search in either direction invalidates the last two levels.

To preserve those cache hits, leave web search in the same state for the whole conversation. On models with preserved thinking, editing the tools also invalidates the thinking blocks after the edit, and a request that sends them back can get a 400 error. Changing tools or instructions by appending a message avoids that error.